**My firewall blocks all egress from our self-hosted Managed Agents sandbox, so the agent can't reach the web. Right?**

Not quite. Your firewall governs the tools that run inside your container, but `web_search` and `web_fetch` never run there. In Claude Managed Agents, those two tools execute on Anthropic's servers whether the environment is `cloud` (Anthropic runs the container) or `self_hosted` (you run it), so no VPC or firewall rule of yours touches their requests. The controls for them live in the agent toolset configuration. You can turn each tool off entirely, or leave it on and restrict it per tool with `allowed_domains` or `blocked_domains`.